**`gpu-job.example.yaml`**

`gpu-job.example.yaml` shows the shape of one GPU step in Binder Gauntlet's Route B on Kubernetes, where each such step runs as a batch Job. For every step, the Claude Code session makes a copy, fills in the name, command and resources, and applies it. It then waits with `kubectl wait` or by polling `kubectl get job`. Finally it saves the output of `kubectl logs` under `jobs/` in the working folder and reads the result.